Section 11, References, is a part of the trial protocol that Claude generates in Step 4 of the clinical-trial-protocol skill in Anthropic's anthropics/healthcare GitHub repository. The skill sets its length at 60-150 lines. It calls for 30-60 references, organized by category, and tells Claude to build them using the research data gathered in Step 1 of the skill.